Connecting a service to Claude makes it available across web, desktop and mobile conversations, but the user still decides in each conversation whether Claude may use it. A calendar can be allowed in one chat and switched off in another. The decision is made through the **+** button in the message box, where each connector is listed under **Connectors** or **Plugins** with an on/off toggle beside it.